**Troubleshooting the "Latency Optimization on the Claude API" Python notebook**

*The notebook cannot find its data or the `desk_agent` module.* Check where you launched it. The Claude Cookbook notebook has to start from its own folder in the cookbooks repo, `latency_optimization/`, because `assets/`, `results/`, and `desk_agent/` are read by relative path. They hold the mock data, the logged runs, and the tasks with their simulated tools and graders. Charts, tables, and statistics come from `latency_stats.py`.

*No API key is picked up.* An Anthropic API key is required. It belongs in a `.env` file in the same directory, written as `ANTHROPIC_API_KEY=your-anthropic-api-key`.

*Imports fail.* The requirements are Python 3.11 or later plus four packages: `anthropic` at 2.2.0 or later, `matplotlib`, `numpy`, and `python-dotenv`. Install or upgrade them in one cell:

```python
%pip install --upgrade "anthropic>=2.2.0" matplotlib numpy python-dotenv
```

*My timings differ from the logged runs.* This can happen without any mistake on your side. Latency on the Claude API shifts with service conditions, so results may not replicate from one run to the next.

*The run used more credits than I expected.* Executing every cell from top to bottom costs about $20 in API credits. Run cells live only when you want to experiment with the inputs.

*The client is configured never to retry.* That setting is deliberate:

```python
client = anthropic.Anthropic(max_retries=0)
```

With the SDK's retries disabled, the notebook's `timed_stream()` function can retry outside the period that it is timing.